A bare figure such as "op 20: 9.5 min/pc" hides how far it can be trusted. It might come from a current routing, or Fusion might have produced it using library feeds, and an estimator looking at the number alone cannot distinguish the two. To close that gap, Anthropic's Claude for Manufacturing plugin requires each machine hour on the internal sheet to state its origin. The requirement is written in `hours-ladder.md`, a reference file for the plugin's `quote-build` skill in the anthropics/claude-plugins-official repository on GitHub.